**Keeping Claude's earlier thinking valid across turns**

To avoid invalidating thinking blocks on a model with preserved thinking such as Claude Opus 5.6, an application should never alter what it has already sent or received. Updates belong in a fresh final message that then stays put. One copy of `system` and `tools`, made for the conversation, serves all its requests. Assistant turns return unmodified, even when a thinking block has empty text. Code written this way satisfies the Claude Platform prefix check and is called an append-only integration.